When nothing is selling, nothing is running out, so asking how many days the stock will last has no useful answer. The arithmetic fails too, because a sales rate of zero as the divisor yields either an error or an absurd figure. Unless the owner has named a season that covers the item, it bypasses the days-of-cover step and goes directly onto the slow-mover list, along with the cash tied up in it. That is how the inventory-planner skill of Anthropic's small-business plugin tells Claude to handle zero-velocity items.